**Questions to settle before connecting self-hosted Claude Managed Agents to a mail server**

*Why does the server need to send mail at all?*
Risk detection uses email for its alerts. A self-hosted Claude Managed Agents server sends a message when a daily check turns up new high-risk sessions, and it sends one when risk detection pauses an agent. You connect the server to an SMTP server once, and you finish that work before you turn on risk detection.

*How does a team get the self-hosted product?*
Access to self-hosted Claude Managed Agents is by request. Contact your Anthropic account team.

*Will any release work?*
The release has to include risk detection. If yours doesn't, upgrade every server before you change the mail settings.

*What must the SMTP server support?*
It has to offer STARTTLS and present a certificate that your Managed Agents server trusts. A certificate from your own certificate authority works once you configure the server to trust that authority. The server must reach the SMTP host directly on port 587, unless you choose another port with `mail.port`. The server doesn't start if that port is `465`.

*Our relay accepts mail without a sign-in. What changes?*
Remove `username` from the `mail` settings and set no password. When the SMTP server does require a sign-in, keep `username` in the settings file and supply the password as `CMA_MAIL__PASSWORD` in the server's environment. Set both values or neither, because a server that has only one of them can't send email.

*How can an operator tell that the settings took effect?*
After the restart, search each server's startup log for this text:

```text
risk detection digest email: on
```

Finding it confirms that the server uses the email settings.